**`/rewind` restore messages in Claude Code**

A `/rewind` code restore in Claude Code can produce two problem messages of different severity. `Restored the code, but skipped N files` is a warning: Claude Code skipped one or more tracked paths instead of writing or deleting through them, and the skipped files were left untouched. `No files were restored` is an error, and it means the restore brought back nothing.